SEP-990, the Model Context Protocol (MCP) proposal created on 2025-06-04 for authorization under an enterprise identity provider (IdP), names a specific benefit for end users. With its extension, they no longer have to connect and authorize the MCP client by hand for each separate service in their organization. MCP clients opt in to this profile when needed. The proposal is a Final historical record, and current requirements are in the MCP specification.